# Design note: the boundaries of the account block in Claude Desktop

**Purpose.** **Block other accounts after a member signs in** is a switch under **Desktop sign-in** in the Enterprise Admin Console. It shuts personal accounts and accounts of other organizations out of Claude Desktop with no device management involved.

**Trigger and scope.** The block is triggered when someone uses Claude Desktop while signed in to your organization. From the app's next start, other accounts are blocked for that computer login, and this holds on personal devices as well.

**Who still gets in.**

- Accounts in your organization.
- Accounts in the organizations on your **Allowed organizations** list.
- A second organization that has the same switch on and shares an account with yours, plus the organizations on its own list, where that shared account uses Claude Desktop.

**What the block leaves open.**

- *Other surfaces.* Sign-ins outside Claude Desktop, such as claude.ai in a browser and the mobile apps, are not covered.
- *Other logins.* A different computer login on the same device is outside the block.
- *Other routes to a model.* People can still configure an inference provider inside the app or use the Claude API account sign-in. Stopping both on devices that use standard Claude Desktop takes a managed profile with `deploymentMode` set to `1p`. The block does not apply on such devices, so the profile needs `forceLoginOrgUUID` as well. A device with `deploymentMode` set this way ignores the admin console.

**Strength.** The switch does not enforce sign-in, since whoever sits at the device is able to remove the block. Enforcement comes from deploying `forceLoginOrgUUID` through device management.